Ahead of a portfolio review, a company's head of litigation wants a rundown on one lawsuit. She tries the workspace command in Anthropic's `litigation-legal` plugin and finds nothing among its options that produces such a report.

She needs a different command. `/litigation-legal:matter-workspace` manages workspaces, with the subcommands `new`, `list`, `switch`, `close` and `none`. Briefings come from a separate command:

```
/litigation-legal:matter-briefing [slug]
```

It takes no subcommand, so the slug, the matter's lowercase hyphenated name, follows the command directly. It produces a briefing on a specific matter, and the `matter-workspace` skill notes that this is useful for in-house portfolio review. The distinction suits her position: matter workspaces are off by default and in-house users run at practice level only, so the briefing command is the one that fits her review.